**Worked example: segment data on a Corp Dev tear sheet in the S&P Global skill**

Suppose a user asks the S&P Global plugin's tear-sheet skill (repository anthropics/financial-services) for a Corp Dev, or corporate development, profile of a company that has announced the pending divestiture of one business unit. The skill's instructions for Claude play out as follows.

First comes setup. Step 3 opens with the creation of a working directory for intermediate data files:

```
mkdir -p /tmp/tear-sheet/
```

Next come the queries to the S&P Global MCP tools. Each time a query step finishes, its results are written to file at once, without waiting for the remaining queries. The Corp Dev reference file has a query plan that says which files follow which step.

Among the files that a Corp Dev sheet uses are these three, shown with their columns:

- `segments.csv`: `period,segment_name,revenue,source`
- `valuation.csv`: `metric,trailing,forward,source`
- `peer-comps.csv`: `ticker,metric,value,source`

Equity Research and IB/M&A sheets use the same three files, while a Sales/BD sheet does not.

The divestiture matters when the segment table is written. Content Quality Rule 14 requires a footnote or parenthetical in that table noting the pending transaction. The skill's own illustration reads "Mobility* — *Pending divestiture, expected mid-2026".

Because the audience is Corp Dev, a second element is required: one line beneath the table giving pro-forma revenue and revenue mix with the divested segment excluded. An IB/M&A sheet would need that line too. Its stated purpose is to spare readers the arithmetic when they assess the "go-forward" business.